"View effective role" is an option in Claude Enterprise that shows every capability, admin permission, and connector a member ends up with, along with the role granting each one. It appears only when two conditions hold: the member's role is set to "Custom," and at least one custom role reaches them through a group. Members holding a built-in role, meaning User, Admin, Owner, or Primary Owner, don't get the option. Their permissions come straight from that role, which leaves no combination of roles to compute.